**Q: I assumed plugin-dev's plugin-settings skill is only relevant if I use the exact words "plugin settings". Is that the only thing it's meant for?**

No, its description is broader than that. The plugin-settings skill, part of the plugin-dev toolkit for Claude Code in anthropics/claude-plugins-official, says it should be used whenever a user wants to make plugin behavior configurable. The description also lists seven topics a user might ask about: "plugin settings", "store plugin configuration", "user-configurable plugin", ".local.md files", "plugin state files", "read YAML frontmatter" and "per-project plugin settings". A question about how to read YAML frontmatter or about plugin state files therefore falls within its stated scope, even though neither one contains the phrase you mentioned.